Rehearsing an investor demo for a carpool-expense splitter, the founder worries about timing. If the Claude-account login goes to Anthropic tonight, will the demo accounts stop working tomorrow?

They keep working, provided that they are test users. After an OAuth app for Sign in with Claude (a beta service) is submitted in the Claude Console, its status is **In review**, unless Anthropic approves it at once. People on the app's **Test users** list can still sign in during that time, so the founder should confirm that each demo account's address is on the list.

The result usually arrives by email, and Anthropic sends it to the person who published the app. If the developer clicks **Submit for review**, the developer's inbox is the one to watch, and the founder should ask to be told.